**Function connector in Claude: what do I actually get out of it?**

A Function member who connects the Function Health connector to Claude gets three things. First, you can see an at-a-glance summary of your lab results organized by category. Second, you can understand which health areas may need more attention. Third, you can get nutrition plans informed by your lab results. You reach all three by asking Claude in plain language, for example "Summarize my overall Function lab results". The connector is offered to Claude Pro, Max, and Ultra users in the United States. Take medical decisions to your physician, because Claude isn't designed to diagnose or recommend treatment.